**Q: Which log events does Claude for M365 send to an OpenTelemetry collector set by an administrator-managed settings document?**

Four records report prompts, model calls, and tool calls:

- `office_agent.user_prompt`: each prompt, when its turn ends.
- `office_agent.api_request`: each model call that completes.
- `office_agent.api_error`: each model call that is refused, fails, is cut off, or that the user stops.
- `office_agent.tool_result`: each tool call recorded as an `agent.tool_execution` span, whether or not traces are turned on.

Each carries `event.name`, `duration_ms`, and the attributes of the span it reports, minus tool output and reply text. Content is limited to the categories the administrator selected. A fifth record, `office_agent.assistant_response`, is sent when the Claude's responses category is selected.